`Client` is an interface element in a Claude Code mod, one of the building blocks (alongside text, boxes, buttons and fields) that a mod draws its interface from. It marks out a region whose contents a second file of the mod draws. `Client` is meant for animation and for pointer input. The type declarations for mods list its props.